**An archived plugin listed without its digest**

If an organization's plugin marketplace for Claude Desktop on 3P lists a plugin archive but `marketplace.json`, the catalog of its plugins, doesn't include that archive's digest, users may find no trace of the plugin on the **Plugins** page. Adding the archive's digest to the catalog file is the remedy. An administrator can tell that a missing digest is behind the absent plugin by opening `main.log` and finding the line `archive has no sha256`.